**We want staff's personal Claude accounts moved into our company org. I still start that from my org's settings, right?**

Not after enrolling in centralized management (beta, Enterprise plans). Parent owners and admins start this process, a domain claim, from the parent console at admin.claude.com. They choose one child organization for accounts to migrate to. The claim covers every Free, Pro, Max, and Ultra account on the domains verified at that point.

Each person picks **Bring what you can** or **Start fresh**. Tell them three things beforehand: their personal account closes whichever option they pick, not everything can move, and they need a seat in the chosen organization to bring their data.